**Keeping a Slack channel on the newest model automatically**

A channel can pick up newer models on its own, with no one revisiting its settings. For that to happen, the person choosing the starting model for the channel's threads asks Claude for a family, for example Opus or Sonnet, and names no version. Whenever a newer member of that family reaches the organization, freshly started threads use it. In Claude Tag (Team and Enterprise plans), this is a channel default model that follows a family.